A product manager at an accelerator wants her team's chatbot to advise founders as an investment analyst would. Her developer currently pastes that instruction in front of every question.

The `system` parameter of `client.messages.create` in the Claude API is the place for it: a description that guides how the model should behave. The Claude Cookbook's March 2024 tutorial on retrieval-augmented generation (RAG) with MongoDB uses it, in Python with `claude-opus-5-5`, to make Claude a Venture Capital Tech Analyst:

```python
response = client.messages.create(
    model="claude-opus-5-5",
    max_tokens=1024,
    system="You are Venture Captital Tech Analyst with access to some tech company articles and information. You use the information you are given to provide advice.",
    messages=[{"role": "user",
               "content": "Answer this user query: " + query
                          + " with the following context: " + search_result}],
)
```

The system text names the role, mentions access to tech company articles, and tells Claude to advise from the information given. The question and retrieved articles go in `messages`.